**Four ways to handle context in a Claude Agent SDK agent, compared**

Anthropic's article "Building agents with the Claude Agent SDK" (September 29, 2025) argues that a prompt alone is not enough: an agent needs to be able to fetch and update its own context. It discusses four mechanisms.

| Mechanism | How it works | Anthropic's assessment |
|---|---|---|
| Agentic search | Claude decides how to load large files, such as logs or user uploads, using bash scripts like `grep` and `tail`. | This is the suggested starting point. |
| Semantic search | Relevant context is chunked, the chunks are embedded as vectors, and the vectors are queried for concepts. | It is usually faster than agentic search but less accurate, more difficult to maintain and less transparent. |
| Subagents | Each works in its own isolated context window and sends only relevant information back to the orchestrator, the agent that spun it up. | They are ideal for sifting through large amounts of mostly unneeded information. |
| Compaction | The compact feature automatically summarizes previous messages as the context limit approaches. | It keeps a long-running agent from running out of context. |

The first two are ways of finding information. Because the file system holds what could be pulled into the model's context, agentic search turns an agent's folder and file structure into a form of context engineering. Anthropic suggests adding semantic search only when faster results or more variations are needed.

The other two manage how much the context holds. The SDK supports subagents by default, and they have a second main use, parallelization: several can work on different tasks simultaneously. Compaction is built on Claude Code's compact slash command.